**How to Design a Go/No-Go Experiment with the Bio-Research Plugin**

A go/no-go experiment tests an assumption so that its result decides whether a project continues, pivots or stops. Phase 6 of the risk assessment skill in Anthropic's Bio-Research plugin instructs Claude to help design such experiments for a project's top 3 highest-risk assumptions.

1. **Head for the critical test.** The phase's key principle is to cut right to the critical go/no-go experiment. It warns against just starting with easy work, since "the risk points aren't going away."

2. **Look for a faster version.** The skill's "Move High-Risk Tests Earlier" strategy asks whether a quicker and cruder test would answer most of what is needed. If validating that a new cell type exists would take 2 years, consider existing markers as a proxy, a first test in a simpler model system, or computational predictions that increase confidence.

3. **Specify six items for each experiment:**
   - the question, meaning exactly what is tested;
   - the experiment, the most direct test possible even if crude;
   - the success criteria, the result that means "go";
   - the failure response, the result that means "pivot" or "stop";
   - the timeline, or how soon it can be run;
   - the resources needed.

4. **Record it in the Risk Mitigation Plan.** This is page 2 of the skill's Risk Assessment Document. For each of the top 3 high-risk assumptions it states the current risk level and timeline, why the risk exists, a mitigation strategy and the go/no-go experiment.

5. **Schedule it first.** The page's revised timeline runs in blocks of months 0-6, 6-12, 12-18 and 18+, and early go/no-go experiments go in months 0-6. Contingency plans on the same page say what happens if an assumption fails.